**I found a wrong expected answer. Do I have to re-run the whole baseline?**

*While reviewing failures in my Claude app's eval, I noticed the ground truth was wrong for some cases. I assume that means calling the model again on everything.*

No model re-run is needed. Correct the ground truth (or the rubric, if that is what was wrong), then re-grade the baseline in place by re-running the judge on the stored transcripts. The error was in the grading, so the outputs you already captured can be scored again under the corrected version. Finish this before round 1 of hill-climbing, the loop of editing the app and re-running the eval, so that your changes are compared against a correctly graded baseline.